Priya maintains a newsletter-digest service. Her home-made setup script creates a new Claude agent every time she tweaks the prompt, and her workspace is filling with near-duplicates.

`ant apply`, part of the `ant` CLI (version 1.30.0 or later), replaces that script with a repeatable loop that keeps track of what it has created:

1. Describe each resource, such as the agent, in a file.
2. Run `ant apply`.
3. Approve the plan that it displays.
4. Commit `claude-lock.json`, the lockfile that the command writes.

When Priya wants a different prompt, she edits the agent's file and runs the same command again:

```bash
ant apply agents/summarizer.md
```

This time the plan lists an update where the first run listed a create. The committed lockfile lets the run change the existing agent, so no duplicate appears.